**Which models, SDK version and beta the two-model team example uses**

To reproduce a team in which `claude-fable-5-1` plans and `claude-sonnet-5-5` does the web reading, use the Anthropic Python SDK at `anthropic>=2.0.0` and pass the beta `managed-agents-2026-04-01` when creating each agent:

```python
import anthropic

BETAS = ["managed-agents-2026-04-01"]
client = anthropic.Anthropic()

worker = client.beta.agents.create(
    name="search-worker",
    model="claude-sonnet-5-5",
    tools=[
        {
            "type": "agent_toolset_20260401",
            "default_config": {"enabled": False},
            "configs": [
                {"name": "web_search", "enabled": True},
                {"name": "web_fetch", "enabled": True},
            ],
        }
    ],
    system="You are a search worker. Finish by calling send_to_parent with your report.",
    betas=BETAS,
)
```

That SDK requirement, beta and pair of default models are the settings of the orchestrator-pattern notebook for Claude Managed Agents that the Claude Cookbook published on July 2, 2026.